**Project A went down and project B went up in an October 2026 report that I'd already saved. Were we billed differently?**

Compare your organization's total in the saved report and the new one. In the Usage and Cost Analytics API (beta header `analytics-usage-cost-2026-08-24`), some usage from before December 15, 2026 (UTC) can change projects, and such a move leaves the organization's total unchanged. October 2026 falls before that date, so a steady total is consistent with usage moving from A to B. If the total changed too, then usage and cost themselves changed, which the API's data freshness rules allow. Changes to a past month are expected either way, since no fixed date makes a month final.